**Q: What rule should trigger the switch from loading all MCP tools to discovering them on demand? A tool count?**

The recommended trigger is a share of the context window, not a number of tools. Model Context Protocol (MCP) clients are advised to implement a threshold in two steps:

1. Define the threshold as a percentage of the context window, for example 1%-5%.
2. Load tool definitions, and once the threshold is reached, switch to progressive discovery.

Progressive discovery is the mode in which the host stops injecting every definition upfront, gives the model a lightweight `search_tools` meta-tool, and loads full definitions only as needed. The 1%-5% range is an example and not a mandated value. Below your chosen threshold, the client can keep loading all tool definitions directly into the model's context.